Aiko runs a small bookshop and is teaching herself to write a server script that asks Claude for shelf-card blurbs. Her first draft contains only the sentence she wants answered, and she suspects that something is missing.

Three things are. Every request to the Anthropic API must include four essential fields:

- **API key:** identifies her request to Anthropic.
- **Model:** the name of the model to use, such as `claude-haiku-4-5`.
- **Messages:** a list containing her input text.
- **Max tokens:** the limit on how many tokens Claude can generate. Tokens are small chunks of text, such as words or parts of words.

Aiko puts her blurb request into the messages list, then adds her key, the model name and a token limit large enough for a short paragraph. All four are required whether she uses an official SDK or plain HTTP requests.